The screen that decides which Claude model tiers are cheap enough to enter an eval-driven cost search can exclude a tier by mistake, and just one mechanism catches it. If the highest tier in the grid fails at low effort and passes only at prices close to those of the tier held above the grid, the search runs that upper tier at low effort before finishing. Its cost estimate uses a token profile measured at matching effort. In the model × effort cost walk, this mechanism is the extension trigger.